Henrik, a history professor, has hardly used AI tools, yet he has been asked to lead a seminar on the subject next semester. He found a course for educators and planned to jump straight in, hoping it would teach him the basics along the way.

The course he found, Teaching AI Fluency on Claude Academy, only lightly covers the foundational AI Fluency concepts. Its curriculum is educator-focused and concentrates on teaching and assessing the 4D AI Fluency Framework. For deeper understanding, participants should complete the earlier course, AI Fluency: Framework & Foundations, before beginning it. The better order for Henrik is to finish AI Fluency: Framework & Foundations first and then start Teaching AI Fluency, where he can turn to the question of how to teach that framework to his seminar students.